When a user names the tabs, lists the column headers or spells out a formula, the delivered spreadsheet is supposed to reproduce them exactly. A cleverer design that calculates something different is treated as a failure, no matter how elegant it is. Typography has a default too: a professional font such as Arial or Times New Roman across the whole file, unless the user asks for something else. Both instructions appear among the output requirements of Anthropic's xlsx skill in the anthropics/skills repository.